**Per-channel access and bundle inheritance in Claude Tag**

Per-channel access in Claude Tag (Claude in Slack, on Team and Enterprise plans) determines what Claude can reach in each place. It works across three levels: Slack as a whole, each connected workspace, and each channel. Bundles, which are named sets of connectors, repositories, domains, plugins, and instructions, are inherited down those levels. A workspace or channel receives what is set above it, and its own access adds to that. Admins reach all three levels from the **Channels** tab under **Claude's access** at `claude.ai/admin-settings/claude-tag`.